**Handoff memo: taking over our Claude Models on Google Cloud (Anthropic managed) rollout**

You are inheriting the work of connecting our C# ticket-summarizing service to Claude. We chose Claude Models on Google Cloud (Anthropic managed), the Google Cloud offering where Anthropic operates the Claude API. Here is what remains and where to read about each part.

**1. The account is not set up yet.** On this offering, account setup comes first and the first request follows it. Both steps are described at https://platform.claude.com/docs/en/build-with-claude/claude-models-on-google-cloud/anthropic-managed. In the Google Cloud console, look for the option labeled **Anthropic managed**. The project gets a new Anthropic organization, and billing runs through Google Cloud Marketplace.

**2. Nobody has chosen roles.** Three IAM roles grant access: `roles/claude.admin`, `roles/claude.user` and `roles/claude.viewer`. Please don't assign them by guessing from the names. The permissions and roles for this offering can be looked up at https://platform.claude.com/docs/en/api/claude-models-on-google-cloud-anthropic-managed-iam-permissions. Keep in mind that access is granted per offering, so the Agent Platform roles that another team holds for the Google managed offering are a separate grant.

**3. One question is open.** Our operations engineer asked whether this offering has audit logs at all. It has audit log types, and the list is in the API reference titled "IAM permissions for Claude Models on Google Cloud (Anthropic managed)", which is the link in item 2.

**4. Details for the first call.** The C# client is `AnthropicGoogleCloudClient`. Requests go to `claude.googleapis.com`, the location is `global`, and the format matches the Claude API. Management happens in the Claude Console at `platform.claude.com`, which you open from the Google Cloud console.